**Design note: a monthly report built on Claude for Government tenant analytics exports**

*Inputs.* A tenant administrator loads the month and the organizations on the **Analytics** page (beta) of the Claude for Government tenant admin portal, clicks **Download CSV**, and saves the files that the report uses:

- **Totals** supplies the summary, as a single line for all selected organizations together.
- **By organization** supplies the main table. It has a line for every selected organization, including those with no usage, so we take the list of organizations from it.
- **By organization, product, and model** supplies the detail. It has lines only for combinations with usage.
- **By billing account** is optional. The menu offers it if the tenant's organizations use more than one billing account, with a line for each account that has a selected organization.

The fifth choice, **This table**, mirrors whatever table was loaded, so the report doesn't depend on it.

*Parsing.* The loader is set to expect UTF-8 with a byte order mark.

*Period check.* Each line's `period_end_utc` is the earlier of two times: midnight after the last day covered, or the hour that the figures run up to. The loader flags any line that ends before midnight after the month's last day. This check wouldn't work on **This table**, where the value is always midnight.

*Footnotes for readers.* Deactivated organizations appear in the list like any other, and their usage counts toward the totals. The billing account attached to each organization is the one it uses today, so the report describes it as the current account and not as the account for the reported month.